**Design note: rolling out Claude Code fast mode behind an LLM gateway**

*Context.* Our developers use Claude Code on the Anthropic API under a Claude Console organization. `ANTHROPIC_BASE_URL` points at our LLM gateway, and the network blocks direct egress to `api.anthropic.com`. We want fast mode, the faster and higher-priced configuration toggled with `/fast`, for live debugging.

*Enablement.* As a Console (API) customer, we have an admin turn the feature on at **Capabilities > Claude Code**. Had we been a Claude AI Team or Enterprise organization, an Owner would have done it at **Organization settings > Claude Code** (claude.ai/admin-settings/claude-code).

*Model constraint.* Fast mode for Claude Opus 5 is in research preview, and a Console organization needs provisioned access for it on top of the admin setting. Until we have that access, Opus 5 fast mode requests hit the fast mode rate limit and fall back to standard speed.

*Network constraint.* Claude Code verifies an organization's fast mode availability before offering the feature, and it sends that check directly to `api.anthropic.com` without following `ANTHROPIC_BASE_URL`. It does use a configured HTTP proxy, but we have none that reaches that host. The check will fail for us even though inference through the gateway works, producing "Fast mode unavailable due to network connectivity issues".

*Options.*

1. Allowlist direct egress to `api.anthropic.com` so that the check can complete.
2. Set `CLAUDE_CODE_SKIP_FAST_MODE_NETWORK_ERRORS=1`, which counts a failed check as available while still respecting a "disabled by your organization" response.

Either option restores fast mode for this message.